Claude Duet, the proactive-agent app that Anthropic announced as a research preview on October 21, 2026, carries over three things from a user's Claude account: memory, skills, and connected apps. The connected apps matter to how the app works, because Claude can take action in the apps that the user has connected.